When an agent reads a large table to reason about one column, the whole table lands in context and Claude pays the token cost for every row it doesn't need. Similar waste arises when a tool result only has to be handed to the next tool. A developer could add hard-coded filters to the tool's design, but the surrounding software, or harness, would still be making an orchestration decision that Anthropic considers Claude better positioned to make. This argument against routing every result through the context window comes from Anthropic's April 2026 article on agent harness design.